**Is `"drop_block"` a one-time fix?**

*I changed the advisor's `max_uses` halfway through a Claude conversation that has thinking blocks. Setting `"drop_block"` got that request through. Can I remove it from the next one?*

Leave it in place. After you edit or remove the advisor tool (beta) in a conversation whose history contains thinking blocks, `thinking.block_binding.prefix_mismatch_behavior` has to be `"drop_block"` on that request and on every later request in the conversation. The edit invalidated those thinking blocks, and this value makes the API drop them. Without it, a request can get a 400 error if the executor model runs the prefix check.

The setting is a beta of its own and requires the `thinking-binding-controls-2026-08-01` header. In the Python SDK, send it alongside the advisor header:

```python
betas=["advisor-tool-2026-03-01", "thinking-binding-controls-2026-08-01"]
```